Dana coaches a weekend running club and wants matching shirts for the group. She already plans training schedules in Claude and wonders whether she can get the shirts made without switching to a separate design site.

The Fourthwall plugin, listed in the Claude marketplace under the tagline "Make custom merch & streetwear", covers this. Its listing says it lets people make custom apparel, merch and streetwear with Fourthwall right inside Claude. To begin, Dana opens the plugin's page at claude.com/marketplace/plugins/fourthwall and uses the "Add to Claude" button. The listing describes the rest as happening in the conversation: she supplies a logo or image, types her ideas, looks at live previews and places an order once she is happy with the result.